Deleting a Google Cloud KMS key that protects a Claude Platform workspace leaves Anthropic unable to recover the protected data, and the workspace can never drop that key or swap in another. Weigh both limits before attaching a customer-managed encryption key (CMEK). The attachment happens on the Data retention page of the Claude Console:

1. Choose the workspace in the top dropdown menu.
2. Select the key under **Encryption key**, then click **Save**.
3. Tick the checkbox about having read the CMEK documentation and click **Confirm**.